An IT administrator runs an internal help desk agent on Claude. Over a year it has collected 25 tools for password resets, laptop orders, room bookings and more. A typical question needs only a couple of them, yet the description of every tool goes out with every request.

Tool search fits this situation. It is the feature to use when an agent has 10 or more tools and most aren't needed in every request. It keeps tool definitions, the text that tells Claude what each tool does, out of what Claude reads until Claude looks a tool up.

The administrator adds Anthropic's `tool_search_tool_bm25_20251119` tool to the tools list and puts `"defer_loading": True` in the definition of each tool that Claude should look up. Looking a tool up costs a little speed, so the tools used in almost every request should not get `defer_loading`.